If an MCP tunnel's page in claude.ai has no **Connect tokens** section, or it displays **Beta token** or a **Beta** badge, the tunnel is a research preview tunnel. That matters when you plan a certificate authority (CA) replacement in Claude Enterprise, since the guidance on upgrading from the research preview should be read before the replacement steps.